A moving company's quote assistant is being ported from the Messages API to Claude Managed Agents. In the old version, the code told the model that a truck-availability check was still running and supplied the answer afterward. The developer expects to carry that logic over unchanged, since both products offer something called async tools.

The shared name covers two separate features. With the Messages API's async tools, the developer's code reports that a call is still running and sends its result later. With Managed Agents async tools, the server does that job, and each call gets at most one result.

For the port, the "still checking" step is removed. The session is created with `async_tools={"type": "enabled"}` on a model that supports it, the client runs the availability check, and it sends a single result once the check finishes. In the meantime the agent can keep answering the customer's questions about packing.